**Response content and `tool_result` blocks in the latency recipe's loop**

Response content from the Messages API, which can include thinking, goes into an agent's history exactly as returned in the Python Claude Cookbook recipe "Multi-agent teams under latency pressure and budgets". The harness, meaning the developer's loop code, owes a `tool_result` only for client-side `tool_use` blocks. Each result refers to the id of the block it answers, with `out` holding the tool's output text:

```python
{"type": "tool_result", "tool_use_id": block.id, "content": out}
```